**Existing sessions don't pick up an agent's new policy**

Sessions that were created before an agent was updated are untouched by that update in the Claude Managed Agents beta on Amazon Bedrock. If the agent now requires a person's approval for tool calls, those earlier sessions don't gain the requirement. Two groups are affected: the agent's own sessions, and the sessions of any coordinator whose agent list includes it. Getting them under the new permission policy means replacing them, which is done by archiving each existing session and starting a new one.